**The guided demo in agent-sdk-workshop**

The guided demo (`01-guided-demo`) in Anthropic's agent-sdk-workshop repository runs one Python Claude Agent SDK agent four times, with a single switch flipped between runs. The job stays constant: brief the user on a fictional company before a meeting. At Stage 0 the agent, configured with `claude-sonnet-4-6`, can only guess. By Stage 3 it searches data sources, hands fact-checking to a sub-agent (a helper agent that the main agent delegates to), and remembers the user's preferences from the last session.